# Design note: dividing the work between Claude and the researcher in a literature review

**Goal.** A literature review done with Claude shifts mechanical sorting away from the researcher, who keeps the synthesis and the original analysis.

**Work assigned to Claude.** Claude searches databases such as PubMed in a systematic way, weighs each paper's relevance to the researcher's specific questions, and organizes the findings.

**The shared working document.** Claude Academy's example on the gut-brain axis shows how this division appears on the page. Claude produced a research roadmap as a Word document. It supplied a visual overview of the papers' distribution across study types, color-coded categories, and detailed profiles of the priority papers, each with a relevance rating and key findings. It also left space for notes throughout, which the researcher fills in while reading.

**Joint work on conflicts.** When the researcher notices that one paper reports a finding and another reports the opposite, the investigation can go to Claude. It analyzes why the two contradict each other and searches for additional papers that might explain the discrepancy or resolve it.

**Work that stays with the researcher.** Citation checking is not fully delegated. Claude is excellent at tracking evidence and is a fast way to find the relevant passage in a paper. Even so, a quote that is central to the argument should be compared with the original paper before the work is submitted, and the researcher verifies the exact wording personally.